**`marketplace_validate_source_not_checked`**

`marketplace_validate_source_not_checked` is a warning code in plugin marketplace validation reports from the Plugins API for Claude Enterprise organizations. A plugin normally receives it when its source is on a host other than GitHub, because the `validate_repository` and `validate_archive` endpoints do not fetch sources from such hosts. The plugin gets its check later, at the time the marketplace actually synchronizes.